**Q: How can I tell whether Claude Code picked up my Anthropic profile or federation setup?**

Type `/status` at the Claude Code prompt. When Claude Code has chosen one of these sources (a profile named in `ANTHROPIC_PROFILE`, the Workload Identity Federation variables, or the active profile), you'll see a `Profile` row naming that source where the `Login method` row would normally be. If the profile is the credential actually in use, `/status` also displays `Organization` and `Email` rows with that profile's account details.